Claude Code sign-in through Console billing depends on one workspace staying active. That workspace, named Claude Code, is created automatically by Anthropic in a Claude Platform organization when a member first signs in to Claude Code with a Claude Console account. Archiving it does not affect a single person or a single team. It disables Claude Code sign-in through Console billing for the whole organization, every member included.